After a company reorganization, a parking-garage feedback summarizer moved to a different AWS account. Its code and role policy were copied over unchanged, yet the ECS task now fails when it asks AWS for an identity token, with this error:

```
OutboundWebIdentityFederationDisabledException
```

The missing piece is an account setting. The task reaches the Claude API through Workload Identity Federation, exchanging a token from AWS STS `GetWebIdentityToken`. That API depends on outbound web identity federation, a flag that applies at the AWS account level and is off by default. Calls fail with this exception until the flag is on.

To fix it, the developer opens **IAM** in the AWS console, selects **Account settings**, and enables **Outbound web identity federation**. The STS issuer URL is unique to each AWS account, so the new account's URL is the one to register as the Claude federation issuer.